Helen is the Owner of her university department's Claude organization, and every request to adjust where Claude operates in Slack lands on her desk. She would like the IT coordinator to take some of them.

The requests reach her for a reason: most controls that restrict where Claude Tag (Claude in Slack) operates require the Owner role in the Claude organization. Channel managers and channel members can take some actions, but most of the controls sit with Owners.

Her department is on the Enterprise plan, which offers a way to share the load. On Enterprise, an Owner can delegate many of these controls through the **Claude Tag Admin** permission. Helen can give the coordinator that permission, keeping in mind that it covers many of the controls and not necessarily all of them.